**The local config file in single-machine setup**

The application's local config file holds the configuration entered during single-machine setup of Claude Desktop on third-party (3P), where one device is configured in the app for third-party inference. That configuration applies only to that device and user account. It can be edited at any time from the same **Configure Third-Party Inference…** window. To return to standard Claude Desktop, choose the Anthropic sign-in option on the sign-in screen.